**Want to bump the replica count on our Helm-deployed MCP tunnel. Can I drop `--version` from the upgrade command to keep it short?**

Keep the flag. Without `--version`, `helm upgrade` can pull a newer chart than the one you meant to run. Edit the replica count in `values.yaml` and apply it with the version pinned:

```bash
helm upgrade mcp-tunnel \
  oci://us-docker.pkg.dev/anthropic-public-registry/charts/mcp-tunnel \
  --version 2.1.0 \
  -n mcp-tunnel \
  -f values.yaml
```

That same command handles the other routine changes to Anthropic's chart, such as routes and NetworkPolicy settings. Pass a complete `values.yaml` rather than `--reuse-values`, because Helm's deep merge can silently leave deleted routes in place. MCP tunnels on Claude Platform are in research preview.